**Getting a graphical view of an MCP server in the browser**

To examine a Model Context Protocol (MCP) server graphically, run `npx @modelcontextprotocol/inspector` without any mode flag. Appending a launch command, as in `npx @modelcontextprotocol/inspector node path/to/server/index.js`, connects the browser interface to that local stdio server. Leaving the target off opens the interface so that servers can be added there. Both forms start the MCP Inspector's Web client, which is what the Inspector runs by default and which offers a richer surface than its CLI and TUI clients.